**Is there a copy-paste mistake in Anthropic's moderation cost estimate? Claude Opus 5 and Claude Opus 4.8 show the same total.**

The totals match because the estimate uses the same rates for both models: $5.00/MTok (per million tokens) for input and $25.00/MTok for output. Applied to the same workload, a social media platform with 1 billion posts of 100 characters per month, the arithmetic is the same for each:

- Input: 28,600 MTok × $5.00/MTok = $143,000 USD
- Output: 1,500 MTok × $25.00/MTok = $37,500 USD
- Monthly cost: $143,000 + $37,500 = $180,500 USD

Within this estimate, then, price gives no reason to prefer Claude Opus 5 over Claude Opus 4.8 or the reverse. Actual costs might differ from these figures.